# Recipe: tuning depth and cost for a Claude API agent

**Goal.** Configure a multi-step agent so that Claude manages its own reasoning while you control how many tokens the work consumes.

**Before you start.** Confirm that the model you call supports adaptive thinking and the effort parameter.

**Step 1. Hand the thinking decisions to Claude.** Adaptive thinking lets Claude choose when to think and how deeply. It makes that choice afresh for every request, which leaves you with no token budget to set or adjust. It also places thinking between tool calls automatically.

**Step 2. Choose a starting effort.** Effort governs the tradeoff between thoroughness and token efficiency, and it sits inside `output_config`. A value of `medium` is often a favorable balance, which makes it a sensible first try:

```json
{
  "thinking": { "type": "adaptive" },
  "output_config": { "effort": "medium" }
}
```

**Step 3. Read some transcripts.** Look at how many tool calls the agent makes, how much it says before acting, and how long its confirmations are. Lowering effort moves all of these:

- Tool calls become fewer.
- The remaining calls are more consolidated.
- There is less preamble.
- Confirmations are terser.

**Step 4. Raise effort where errors are expensive.** For a task in which being correct matters more than what the run costs, such as a difficult database migration, use `max`:

```json
{
  "thinking": { "type": "adaptive" },
  "output_config": { "effort": "max" }
}
```

Only the effort value differs between the two fragments. The `thinking` setting has no budget figure to change when a task gets harder.